A declined prompt is easy to miss in batch output from Claude Platform, since the result type gives no sign of it. When a safety classifier turns down one of the Messages API requests in a batch, the entry is reported with the type `succeeded`. The place to look is the message's stop reason, which for a declined request has the value `refusal`.